**Planning an upgrade off `claude-opus-4-5-20251101`. Can I just multiply my old token counts by some factor for the newer Claude models?**

Recount them. Claude 4.7 and later models, along with Claude Mythos Preview, use a newer tokenizer, the component that splits text into tokens. The same input text produces approximately 30 percent more tokens on those models than on earlier ones such as `claude-opus-4-5-20251101`.

That percentage is only approximate. The exact increase depends on the content and the shape of the workload, so a fixed multiplier can be off for your prompts. Run them through `messages/count_tokens` with `model` set to the model you plan to use, and replace the counts you measured against the earlier model.